# Consolidation Column Versus Nested IF Formulas

A discounted cash flow (DCF) model built under the dcf-model skill in Anthropic's financial-services repository supports three scenarios. A selector cell in the sheet header takes 1 for Bear, 2 for Base or 3 for Bull, and a formula beneath it shows the case name. Each scenario has its own assumption block running horizontally across projection years (FY1, FY2, etc.), with a section header, a column header row and data rows. The eight assumptions are Revenue Growth %, EBIT Margin %, Tax Rate %, D&A % of Revenue, CapEx % of Revenue, NWC Change % of ΔRevenue, Terminal Growth Rate and WACC.

There are two ways to carry the chosen scenario into the projections.

**Scattered IFs, which the skill rejects.** Each projection row tests the selector itself:

```
=E29*(1+IF($B$6=1,$B$10,IF($B$6=2,$C$10,$D$10)))
```

**A consolidation column, which the skill prescribes.** One column, labelled for example "Selected Case", pulls values from the scenario blocks, and the projection rows point to it:

```
=E29*(1+$E$10)
```

In this pattern `$E$10` is the consolidation column's cell for Year 1 growth. According to the skill, centralizing the scenario logic is cleaner, easier to audit and prevents formula errors.

Some inputs sit outside the scenario mechanism entirely. Market Data, which covers current stock price, shares outstanding, market cap as a formula, and net debt (or net cash if negative), is not case dependent.

Borders reflect this arrangement. Scenario assumption tables (Bear | Base | Bull | Selected) are outlined with thin 0.5pt borders, as is the historical vs projected financials matrix. Medium 1pt borders run between sub-sections: Growth Assumptions vs EBIT Margin vs FCF Parameters, and Company Details vs Historical Performance.